Deferring all of a calendar server's tools while disabling event search needs only two settings in the beta MCP connector of the Claude Messages API. Deferral means that a Model Context Protocol (MCP) tool's description is not sent to the model initially.

```json
{"type": "mcp_toolset", "mcp_server_name": "google-calendar-mcp", "default_config": {"defer_loading": true}, "configs": {"search_events": {"enabled": false}}}
```

Nothing here sets `enabled` for the other tools, so the system default of `true` fills it in. All tools, `search_events` included, inherit `defer_loading: true` from `default_config`, and `configs` supplies the `enabled: false` on `search_events`. Configuration merging produces this result.